An organization that is applying to one of Anthropic's verification programs for access to Claude Mythos 5.1 may want to read that model's safety evaluations beforehand. A company building on Claude Fable 5.1 may want the equivalent material for its own model. Both will find the evaluations, along with the deployment decisions, in the same document: the joint system card for Claude Fable 5.1 and Claude Mythos 5.1 at https://www.anthropic.com/claude-fable-5-1-mythos-5-1-system-card.